**Beta `context-management-2025-06-27` and preserved thinking**

`context-management-2025-06-27` is the Claude API beta for server-side context editing with `clear_tool_uses_20250919`. In a conversation that relies on preserved thinking, this is how old tool results get cleared later on, since clearing them on the client counts as a history edit. It also reaches images: a picture returned inside the `tool_result` of the tool that produced it can be cleared by server-side context editing, so the client never has to strip it from an earlier turn.